Update Service Account Workspace Member, a beta Claude API endpoint, can be called with curl to make a service account a workspace admin:

```bash
curl https://api.anthropic.com/v1/organizations/workspaces/$WORKSPACE_ID/service_accounts/$SERVICE_ACCOUNT_ID \
    -H 'Content-Type: application/json' \
    -H 'anthropic-version: 2026-10-21' \
    -H "Authorization: Bearer $ANTHROPIC_API_KEY" \
    -d '{
          "workspace_role": "workspace_admin"
        }'
```

Despite its name, the variable `$ANTHROPIC_API_KEY` must hold an OAuth access token with the `org:admin` scope. An Admin API key is not accepted. `$WORKSPACE_ID` and `$SERVICE_ACCOUNT_ID` supply the two path parameters.